Zero data retention, or ZDR, covers Claude structured outputs with a qualification, and restrictions apply to the models designated as Covered Models. Under that arrangement neither your prompts nor Claude's outputs are stored. The exception is the JSON schema you send, which is cached for as long as 24 hours after it was last used. Tools marked `strict: true` (strict tool use) get the same treatment, since they run through the same grammar pipeline as JSON outputs.